Diagnostics, a subagent in the support-desk example of anthropics/single-agent-loop-kit, was given the verdict "as-tool" by the audit dated 2026-10-08, which means it is to be called as a tool. The audit's confidence was only medium. Its plan explains that diagnostics reads about 31k tokens per call, a 900-line log where about 7 lines matter, and returns a five-sentence answer from one brief.